To have `claude-opus-5-6` build a slide presentation from Python, add two arguments to an ordinary `client.messages.create` call. One declares the code execution tool, where Skills run. The other is `container`, listing the PowerPoint Skill that Anthropic provides pre-built. That Agent Skill has the ID `pptx`:

```python
client = anthropic.Anthropic()

response = client.messages.create(
    model="claude-opus-5-6",
    max_tokens=4096,
    tools=[{"type": "code_execution_20250825", "name": "code_execution"}],
    messages=[
        {"role": "user", "content": "Create a presentation about renewable energy"}
    ],
    container={
        "skills": [{"type": "anthropic", "skill_id": "pptx", "version": "latest"}]
    },
)
```